**What goes in the params of the MCP "subscription acknowledged" message?**

*I'm writing a Model Context Protocol server for version 2026-07-28 and need to confirm a client's subscription. Which parameters does that confirmation take?*

The confirmation is the `notifications/subscriptions/acknowledged` notification, and the type of its parameters is `SubscriptionsAcknowledgedNotificationParams`. There are two fields. `notifications` is required and has type `SubscriptionFilter`. `_meta` is optional, has type `NotificationMetaObject`, and comes from the base `NotificationParams` type.

```ts
interface SubscriptionsAcknowledgedNotificationParams {
  _meta?: NotificationMetaObject;
  notifications: SubscriptionFilter;
}
```

Put into `notifications` the notification types your server agreed to honor for that `subscriptions/listen` subscription. The subscription's ID travels in `_meta` under the key `io.modelcontextprotocol/subscriptionId`, for example with the value `"listen-1"`.